Finishing the OAuth flow described in the Authorization section of the Model Context Protocol (MCP) specification leaves you with an access token, which Claude's beta MCP connector then needs in order to reach the protected server. The token goes in the same server definition as the server's `type`, `url` and `name`:

```json
{"mcp_servers": [{"type": "url", "url": "https://example-server.modelcontextprotocol.io/sse", "name": "authenticated-server", "authorization_token": "YOUR_ACCESS_TOKEN_HERE"}]}
```

Getting the token ahead of the Messages API call, and refreshing it, is your application's job. The field that passes it along is `authorization_token`.